Before a demo at a trade fair, a product manager asks her developer two things about their agent: are the shell and file-editing tools switched on, and what rule governs their execution?

The developer looks it up with the Anthropic Terraform provider, in public beta. The `anthropic_beta_bedrock_agent` data source reads a Managed Agents agent on Amazon Bedrock, and its per-tool settings sit in the list `tools.agent_toolset_20260401.configs`. The `bash` and `edit` configurations each expose the same two read-only attributes. `enabled` is a Boolean, which answers the first question. `permission_policy` is the permission policy for tool execution, which answers the second, and it is a nested object rather than a string. He checks four values in total:

```text
tools.agent_toolset_20260401.configs.bash.enabled
tools.agent_toolset_20260401.configs.bash.permission_policy
tools.agent_toolset_20260401.configs.edit.enabled
tools.agent_toolset_20260401.configs.edit.permission_policy
```